`CacheControlEphemeral.Type` is filled in automatically with `"ephemeral"` in the Claude C# SDK, so prompt caching code does not assign it. The class also has an optional `Ttl` (time to live) property, which takes `Ttl.Ttl5m` or `Ttl.Ttl1h`. An empty `new CacheControlEphemeral()` is valid, and `new() { Ttl = Ttl.Ttl1h }` sets the lifetime explicitly.

```csharp
CacheControl = new CacheControlEphemeral { Ttl = Ttl.Ttl1h },
```